**Eighteen tools for working with Windows**

Eighteen tools are named on the Claude marketplace page of one open-source MCP server for the Windows OS. Arranged alphabetically, they are App, Click, Clipboard, FileSystem, Move, MultiEdit, MultiSelect, Notification, PowerShell, Process, Registry, Scrape, Screenshot, Scroll, Shortcut, Snapshot, Type and Wait. The server that supplies this set, bridging large language models and Windows, is called Windows-MCP.